**My cleanup script strips `www.` from Claude Managed Agents domain lists because I thought the API treats both spellings as one and would flag a duplicate. Right?**

That assumption is mistaken. In `allowed_domains` and `blocked_domains` for `web_search` and `web_fetch`, `www.example.com` and `example.com` are different domains, so a list containing both passes the no-duplicates rule.

Stripping the prefix also changes the meaning. A leading `www.` is an ordinary subdomain, which means `www.example.com` does not cover `example.com`, whereas the bare `example.com` covers both names along with every other subdomain. If that wider coverage is what you want, list only the bare domain. Have the script remove repeats afterward, since turning both spellings into `example.com` would create a real duplicate.